**Q: I've run agents in production for a while, and I'm curious how Curative's system gets better over time. My understanding is that the fixes come from a separate review of old conversations. Is that right?**

Yes. The health insurer Curative improves its agent system from outside the run. Every few days, CEO Fred Turner hands Claude Code the same prompt, which tells it to sample the last 10,000 runs, flag anything weird, and open a PR (pull request) to fix it. In Turner's words, "The improvement loops come from running Claude Code over lots of historic conversations and asking how could this have gotten better." A run of Gwen, Curative's provider-contracting agent, covers one provider.